"If nobody may delete old versions, won't they pile up forever?" The question comes from a developer at a bakery chain, who was about to schedule a nightly purge for the Amazon S3 bucket that the chain holds for Enterprise Frontier Safeguards (EFS) on Claude Platform.

A purge of the retained-data folders `slab/` and `safeguards-data/slab/` is unnecessary, and it would fail. The bucket policy statement `NobodyHardDeletesSlabVersions` denies `s3:DeleteObjectVersion` there to every principal, so no request can permanently delete a version. Lifecycle rules do the removal instead: `anthropic-slab-noncurrent-expiry` and `anthropic-safeguards-slab-noncurrent-expiry` expire noncurrent versions, meaning replaced or soft-deleted ones, after 3 days. The deny statement does not block them.

The statement matters again if the chain ever wants the bucket completely empty. In that case `NobodyHardDeletesSlabVersions` has to be removed from the bucket policy first.